**A 10-minute failure in place of a silent hang**

Ten minutes became the point at which Claude Code gave up on a stalled stream and reported a clear error, starting April 17, 2026. The earlier outcome had been a silent hang with no message to explain it. This change, part of Claude Code 2.1.113, applied to subagents that stall mid-stream.